Rules for building shopping and merchant agents on the anthropics/commerce-agents packages are divided into six areas, one Claude Code skill per area. Architecture is in `commerce-architecture`, caching in `commerce-prompt-caching`, presentation tools in `commerce-ui-tools`, fencing and identity in `commerce-trust-safety`, eval cases and scorers in `commerce-evals`, and staged changes and host approval in `commerce-merchant-operations`. These six are the skills of Anthropic's commerce-builder plugin.